The Mythos models Claude Mythos 5.2, Claude Mythos 5.1 and Claude Mythos 5 work with data residency, including the `inference_geo` control over where inference runs, on two platforms. The Claude API lists them for the Messages API and for Managed Agents. Claude Models on Google Cloud (Anthropic managed) lists them for the Messages API; there, workspace geo (where data is stored at rest) and the workspace's inference geo settings are not configurable. Claude Platform on AWS lists no Mythos model for the feature.